Checking an external plugin at a new commit means bringing its files onto a CI runner, which raises the question of whether the plugin's code gets run there. During the marketplace SHA refresh in `anthropics/claude-plugins-community` it does not: the only command applied to the cloned content is `claude plugin validate`, so nothing from the cloned repository executes. The action built this way is `bump-plugin-shas`, which shares the security posture of step 30 in `validate-plugins`.